Consider an application on Anthropic-hosted Microsoft Foundry that lowers effort for routine follow-ups with Claude Fable 5.1 and is about to migrate to Azure hosting. That model is not listed for the technique at the destination, and neither are Claude Fable 5.2, Mythos 5.2, Mythos 5.1 or Opus 5.6. To keep changing effort mid-conversation, the application needs Claude Opus 5.5, Opus 5, Sonnet 5.6, Sonnet 5.5 or Haiku 5.5, the five models that Microsoft Foundry (hosted on Azure) lists for the per-message effort beta in the Messages API.